Creating a Console Admin API key is the step that grants access to the beta Safety Cases API on Claude Platform, once the Compliance API is on. An organization admin creates the key, and the process offers no scopes to pick. Any such key made while the API is available to the organization can reach the Safety Cases that Anthropic sends it. For that reason, keep the group of people who can create or hold these keys small, and delete keys that are no longer needed.